The finance lead at a sports analytics startup wants to know whether very long prompts carry a premium. The app has two jobs: short match recaps of about 20,000 tokens, and season reviews that send roughly 250,000 tokens of play-by-play data.

On the Claude API, long-context requests are billed at standard pricing. There is one exception: on Claude Haiku 5.5, prompts over 100,000 tokens cost more.

For the startup, the answer therefore depends on the model. The recaps stay below the 100,000-token threshold on Claude Haiku 5.5. The season reviews cross it and would cost more on that model, whereas on another Claude model with a large enough context window they are billed at standard pricing. To see which side of the threshold a prompt falls on, the developer can estimate it with the token counting API before sending.